**Q: `claude --cloud` gives a clone error on our GitHub Enterprise Server repo. What do I check?**

Ask an Owner of your Claude organization to confirm two things:

- The admin setup for GitHub Enterprise Server (GHES) is complete, and the GitHub App created in that setup is installed on the repository you're working in.
- The hostname shown in **Organization settings > Git providers** matches the hostname in your git remote.

The second check matters because Claude Code detects the GHES host from the git remote in your working directory and routes the cloud session through your organization's configured instance. If your remote is `git@github.example.com:platform/api-service.git`, for example, the configured hostname should be `github.example.com`. Cloud sessions on GHES repositories are available for Team and Enterprise plans.